**`VideoCanvasManager` in the Zoom plugin's Windows example**

`VideoCanvasManager` is a C++ class in the Windows Video SDK video-rendering example of the Zoom plugin for Claude, found in the partner-built folder of the GitHub repository anthropics/knowledge-work-plugins. Its constructor takes a parent `HWND` (a Windows window handle) and an `IZoomVideoSDK*`. Every video it manages is drawn in a child window of its own, and its destructor releases them all through `UnsubscribeAll()`.

```cpp
VideoCanvasManager::VideoCanvasManager(HWND parentWindow, IZoomVideoSDK* sdk)
    : m_parentWindow(parentWindow)
    , m_sdk(sdk)
    , m_selfVideoWindow(nullptr)
    , m_selfCanvas(nullptr) {
}

VideoCanvasManager::~VideoCanvasManager() {
    UnsubscribeAll();
}
```